**Q: My understanding is that the claude-for-manufacturing intake form keeps "the customer never said" separate from "the customer said two different things." Correct? What goes in each?**

That is correct. The intake form that `customer-inquiry-intake` hands to `quote-build` has two registers.

The `missing_register` holds fields that were never stated. Each entry requires `line_no` (an integer or null), `field`, `why_it_matters` and `should_have_come_from`.

The `ambiguous_register` holds fields stated more than once with different values. Each entry requires `line_no` (again an integer or null), `field`, `values_found` and `why_it_matters`. The `values_found` list gives every value with its `source_ref`, the pointer to where it appeared.

The contract keeps them apart because the remedies differ: a field never stated needs a question to the customer, while one stated contradictorily needs a decision.